**Lifting the hold when no connection was ever made**

If the first request of a customer token refresh fails to connect to `auth.claude.com`, the refresh token stayed inside your process and can be sent later. Anthropic's Python sample for Linked billing (Claude Platform OAuth, a beta service) has already put the stored record on hold by then, so it writes the original tokens back with your `save_tokens()` function and re-raises. The errors that get this treatment are `httpx2.ConnectError` and `httpx2.ConnectTimeout`. All other `httpx2.TransportError` failures are handled as a lost refresh that may have gone through.

```python
except (httpx2.ConnectError, httpx2.ConnectTimeout):
    # The refresh token never left this process, so take the hold off.
    save_tokens(connection_id, tokens)
    raise
```